A protein engineer at a small startup notices that his cloud compute charges are still growing, although the desktop research app that launched the work stopped letting him in. He had assumed that everything halted with it.

The charges come from Modal jobs started from the standalone Claude Science app. Access to that app ended on December 16, 2026 (January 8, 2027 for Enterprise), but Modal jobs keep running after access ends, and they keep billing too.

The output is also at risk. Results of these Modal jobs can be lost unless Claude wrote them to a Modal Volume. If Claude did write his results to a Modal Volume, that is the place to look for them. If it didn't, he may be paying for a run whose results he can't recover.